`user.message` and `user.interrupt` are events a client sends to a Claude Managed Agents session, and each shows up on the stream twice. The first appearance has `processed_at: null`, meaning the event is queued behind earlier ones. The second has a timestamp in `processed_at`, filled in once the agent processes the event. One case breaks the pattern: a `user.interrupt` sent while the session is paused at its budget is accepted, ignored, and never appears on the stream at all.